**plan-zoom-integration in the Zoom plugin: it's flagged as user-invocable, right? The file shows a slash command.**

It is not flagged that way. The plan-zoom-integration skill, from the partner-built Zoom plugin in Anthropic's knowledge-work-plugins repository, does document a slash-style usage line:

```text
/plan-zoom-integration $ARGUMENTS
```

Its frontmatter, the metadata block at the top of SKILL.md, also supplies a hint for the argument. In that same block, though, `user-invocable` is set to false:

```yaml
argument-hint: "<what you want to build>"
user-invocable: false
```

So the file contains both things: a written usage pattern that takes a description of what you want to build, and a setting that marks the skill as not user-invocable.